**Q: Several nulls near `stop_reason` in a Claude Messages API reply. Failed request?**

Those nulls do not mean failure by themselves. Anthropic's example of a successful (HTTP 200) response to `POST /v1/messages` has them too. In that example, `stop_reason` is `"end_turn"`, while `stop_sequence`, `stop_details` and `diagnostics` are all `null`:

```json
{
  "diagnostics": null,
  "stop_details": null,
  "stop_reason": "end_turn",
  "stop_sequence": null
}
```

This excerpt shows only those four fields. The same response also includes a normal text reply in its `content` array, along with token counts in `usage`. If you map the Claude Messages API response onto typed structures, let `stop_sequence`, `stop_details` and `diagnostics` accept `null`, since the example success case returns exactly that for all three.